A build engineer named Tunde likes the review that his team runs by hand inside Claude Code sessions, and he wants the nightly pipeline to run it when nobody is at a keyboard. The pipeline needs output it can capture and a signal that tells it whether the step worked.

Claude Code 2.1.120 added a subcommand for this case: `claude ultrareview [target]`. It runs the `/ultrareview` slash command non-interactively, so it can be called from CI or from scripts. Findings are printed to stdout, and the `--json` flag gives raw output:

```bash
claude ultrareview --json
```

The exit code reports how the run ended. The subcommand exits 0 on completion and 1 on failure, so Tunde's pipeline can read the findings from stdout and use the exit code to learn whether the review finished.